**Python SDK, parent org key. Shortest way to print one month of cost per child org?**

Group the cost endpoint of the Usage and Cost Analytics API (beta) by `organization_id`. This gets October 2026:

```python
import anthropic

client = anthropic.Anthropic()

rows = client.beta.organization.analytics.cost.list(
    starting_at="2026-10-01T00:00:00Z",
    ending_at="2026-11-01T00:00:00Z",
    group_by=["organization_id"],
    limit=100,
)

for row in rows:
    print(f"{row.group.organization_id}: {row.cost.amount} cents")
```

The key must be a `read:analytics` key created at the parent organization level, because only a parent's key can group this way. Each row identifies the child in `row.group.organization_id` and gives its cost in `row.cost.amount`. That amount is in cents, so `"41280.000000"` means $412.80. `ending_at` is exclusive, which is why the range ends on November 1.